**Porting federated Claude API authentication to another SDK language**

Moving a workload that uses Workload Identity Federation from one Anthropic SDK to another means finding where the new SDK accepts the identity token, for example a Microsoft Entra access token. The name changes with the language:

| SDK language | Option |
| --- | --- |
| Python | `identity_token_provider` |
| TypeScript | `identityTokenProvider` |
| PHP | `identityProvider` |
| C# | `IdentityTokenProvider` |
| Go | `option.WithFederationTokenProvider()` |
| Java | `IdentityTokenConfig` |
| Rust | `.identity_token()` |

The PHP name has no "Token" in it, and the TypeScript and C# names differ only in the case of the first letter.